Claude Models on Google Cloud (Anthropic managed) makes Claude Managed Agents memory stores available in beta for all models. A memory store lets an agent hold on to project conventions, domain context and similar information beyond a single session. One exception applies: sessions on self-hosted environments have no memory store support on this platform. Store calls need the `agent-memory-2026-07-22` beta header, and a call that also includes `managed-agents-2026-04-01` gets a 400 error.